**Q: I suspect my shell startup file is corrupting my Claude Code hook's JSON. How do I prove it?**

Use the debug log. Launch Claude Code in debug mode:

```bash
claude --debug
```

Trigger the hook, then search the log for this text:

```text
Hook output does not start with {
```

That message points to output arriving on stdout ahead of your JSON, such as an `echo` from your shell profile. The log is the place to look because the transcript stays quiet: unless the hook is async, Claude Code reads such output as plain text, and a hook that exited 0 shows no error. The fix is to limit the profile's `echo` statements to interactive shells.